Tomasz runs a small bicycle shop and is scripting a way to read supplier delivery slips he photographs on his phone. The pictures sit in a folder on his laptop, and he is unsure how a file on disk gets into a request to Claude.

With the Anthropic Python SDK, a local image can travel as base64, an encoding that represents binary data as text. There are three steps: open the file in binary mode (`"rb"`), base64-encode the bytes, and decode the result to a UTF-8 string.

```python
import base64

image_path = "delivery_slip.png"
with open(image_path, "rb") as image_file:
    base64_string = base64.b64encode(image_file.read()).decode("utf-8")
```

That string becomes the `data` value in an image block of the user message:

```python
{"type": "image", "source": {"type": "base64", "media_type": "image/png", "data": base64_string}}
```

The Claude Cookbook transcription recipe wraps these steps in a helper called `get_base64_encoded_image(image_path)`, which Tomasz can call once per slip.